Format, animation, size and count all matter to the MCP connector (beta, `mcp-client-2026-11-21` header) when a Model Context Protocol (MCP) tool returns images to the Claude Messages API. The API can leave an image out when it is not JPEG, PNG, GIF or WebP, when it is animated, or when it is very small. It can do the same when the images are too large or too numerous. These are possible omissions rather than guaranteed ones, and other causes exist.